**Keeping an MCP server to fewer places in Claude Tag**

To stop a custom MCP server from becoming available everywhere in Claude Tag, an admin connects it for a single workspace or channel, or adds it to a new bundle so that it covers the places that bundle applies. The route that switches a server on across all workspaces and channels is the **Claude's connectors** tab, which does so for any server whose host isn't listed there yet.